**Procurement note: payment terms for Claude Enterprise**

*Purpose.* This note sets out what a finance team needs to know before choosing how to buy the Claude Enterprise plan. Self-serve means purchasing online, and sales-assisted means purchasing through Anthropic's Sales team.

*Payment instruments.* Self-serve takes a card or an ACH bank transfer. Sales-assisted takes credit card, ACH, or invoicing. A team planning to put a large sales-assisted bill on a card should note the threshold: invoices of $50,000 or more are payable only by bank transfer, by ACH or by wire.

*Currency.* USD is the sole currency on self-serve. Multi-currency payment is supported on sales-assisted plans.

*Cash flow.* Enterprise usage is charged on top of the seat fee. Under self-serve, money for usage leaves before the usage happens, in the form of credits bought upfront. Under sales-assisted, the bill comes monthly in arrears.

*Lead time.* A new self-serve organization that selects ACH has no active plan until its payment reaches Anthropic, and that may take up to five business days.

*Triggers for involving Sales.* Any one of three requirements points to a sales-assisted plan: invoicing, dedicated customer success management, or a currency other than USD.

*Other channel.* The AWS Marketplace also carries Claude Enterprise, in addition to the two routes compared above.